Prompt hooks and agent hooks in Claude Code have a concurrency limit that came with version 2.1.302. At most 12 of them for one event run at a time, and the rest wait their turn. For example, if 15 such hooks belong to the same event, 12 can run together while the remaining 3 wait.